A travel agency's itinerary assistant lets agents pause mid-session to phone a hotel. Its developer wants to record which working environment Claude used for the draft itinerary, and when that environment lapses. For now the app runs a timer based on a guess.

Both values arrive with the reply. Agent Skills run through the code execution tool in a container, the environment that holds the execution state. When a Claude Messages API request uses Skills, the response includes a `container` object with two useful fields: `id`, which identifies the container, and `expires_at`, its expiry timestamp. The Python SDK exposes the first as `response.container.id`.

The app can save both next to the agent's session and use `expires_at` in place of its timer. To keep working in that container, a later request sends the `id` inside its own `container` object, beside the `skills` list.